`grader_too_strict`, `grader_too_lenient` and `trivially_cheatable` are the flags with which a per-case eval auditor (one model call reviewing one case of a Claude eval) reports weaknesses in the grader. The audit prompt defines them this way:

```
- grader_too_strict: are there clearly correct answers the grader as described would reject?
- grader_too_lenient: are there clearly wrong answers the grader as described would accept?
- trivially_cheatable: is there a shortcut that satisfies the grader without solving the task?
```

All three are judged from a description of the grader's behavior that is supplied in the audit prompt.